**Questions before adopting the Claude SDK tool runner**

*What does it do?*
The tool runner is an SDK helper that runs tools when Claude calls them, handles the request/response cycle, manages conversation state, and provides type safety and validation.

*Can I pick a model on which it is generally available?*
No. Beta status applies to the tool runner on every model. Moving from `claude-sonnet-4-6` to `claude-opus-5-6`, for example, leaves the status unchanged.

*My application calls the Claude API directly. What is covered?*
Two APIs are covered: the Messages API and Managed Agents. Both are in beta, and both accept all models. Claude Platform on AWS has the same coverage.

*Is Amazon Bedrock the same as Claude Platform on AWS for this purpose?*
They differ. Amazon Bedrock and Amazon Bedrock (bedrock-runtime) support the tool runner with the Messages API, in beta, for all models. Tool runner support with Managed Agents is listed for just two platforms, the Claude API and Claude Platform on AWS.

*What about Google Cloud and Microsoft?*
Claude Models on Google Cloud (Anthropic managed), Claude Models on Google Cloud (Google managed) and Microsoft Foundry follow the Bedrock pattern: beta support through the Messages API for all models, with no Managed Agents listing.

*The runner provides validation. Which feature makes Claude's tool inputs follow my schema?*
That feature is strict tool use, which enforces JSON Schema compliance on the inputs that Claude passes to a tool. It is a Claude Platform feature with its own name, separate from the runner's type safety and validation.